Zendesk's Claude-powered custom agents were in early access when Anthropic's Zendesk case study appeared, with general availability planned for Zendesk's AI Summit in November. Several large customers were getting ready to move much more volume onto them. "We have four or five customers who are going to run 20 million tickets through these agents powered by Claude every year," said Abhinay Kathuria, Director of AI/ML at Zendesk.